In the Rust SDK for the Claude API (the `anthropic` crate, currently in beta), the `.thinking()` setter on `MessageCreateParams` configures extended thinking. Passing it `ThinkingConfigAdaptive::new()` selects adaptive thinking, and chaining `.display(ThinkingDisplayMode::Summarized)` asks for the thinking output in summarized form. Both types are imported from `anthropic::types::messages`.

```rust
use anthropic::types::messages::{ThinkingConfigAdaptive, ThinkingDisplayMode};

let params = params
    .thinking(ThinkingConfigAdaptive::new().display(ThinkingDisplayMode::Summarized));
let message = client.messages().create(params).await?;
```

Here `params` is an existing `MessageCreateParams` and `client` comes from `Client::from_env()`.